After submitting a vulnerability report about Anthropic's Rust SDK, a reporter can expect two things from Anthropic. The report will be acknowledged, and Anthropic will work with the reporter on a timeline for fixing the vulnerability and disclosing it. Anthropic makes this commitment under the "Response" heading of the security policy for the Anthropic SDK for Rust (anthropics/anthropic-sdk-rust).